Printing a summary of Claude Opus 5.6's thinking next to its answer takes an explicit setting, since this model leaves the `thinking` field empty by default. In the Anthropic Python SDK, add `"display": "summarized"` to the adaptive `thinking` value passed to `messages.create`. The summary is then read from `block.thinking` and the reply from `block.text`, chosen by `block.type`.

```python
import anthropic

client = anthropic.Anthropic()
response = client.messages.create(
    model="claude-opus-5-6",
    max_tokens=16000,
    thinking={"type": "adaptive", "display": "summarized"},
    messages=[{"role": "user", "content": "Plan a no-downtime move of a 2 TB orders table."}],
)
for block in response.content:
    if block.type == "thinking":
        print(block.thinking)
    elif block.type == "text":
        print(block.text)
```